**LZ Virtual Mail: Postal Mail Inside Claude**

LZ Virtual Mail is a listing in the Claude Marketplace that connects Claude to LegalZoom Virtual Mail. Its tagline is "Manage your physical mail from anywhere." LegalZoom Virtual Mail digitizes postal mail, both business and personal, and the listing lets a user find, understand and manage that digitized mail directly in Claude.

Finding mail is the first activity. A user can ask about new or unread mail or search for a specific item. Six attributes are available for locating an item: sender, recipient, date, status, tag and content. Someone who remembers only who sent a letter can search by sender, while someone who remembers only what it was about can search by content.

Understanding mail is the second activity. For scanned documents, the user can read the item in Claude or ask for a summary of it.

Managing mail is the third. Folders and tags keep digitized items organized. The user can also review the status of the mailbox and its alerts, and can check how far a mail-handling request has progressed.

One prerequisite applies to all of this: a LegalZoom Virtual Mail account is required. Holding an account does not guarantee every capability, because some features depend on four things: the user's account, the plan, the verification status and the actions available for each mail item. Two users may therefore see different options, and a single user may find that an action offered for one piece of mail is not offered for another.